# Briefing for admins: what @Claude scopes pass down and what they keep

**Subject.** The `config-guide` skill, part of the claude-tag-troubleshoot plugin in the GitHub repository anthropics/claude-tag-plugins, treats the agent as @Claude's unit of identity. Sessions belong to an agent, and so does a set of configuration: model, skills, plugins, default GitHub repos, default environment and custom instructions. Agent scopes overlay this configuration for one Slack workspace or one channel, beneath the org-level agent.

**Main point.** A scope does not inherit or override its parent wholesale. Inheritance is decided field by field along the chain from channel to workspace to org. Depending on the field, values are concatenated, merged as a union, taken from the first non-empty level, or not inherited at all.

**Limit one: children cannot subtract.** Skills and plugins combine by union, and custom instructions combine by concatenation. Since both methods only add, a child agent scope is no tool for removing a skill, plugin or instruction that a parent supplies. If a workspace agent scope carries an instruction, the channel agent scopes under it carry that instruction too.

**Limit two: memory does not travel.** Memory is per agent scope and is never inherited. Each agent scope has its own isolated memory store, so two channel agent scopes in the same workspace keep separate stores, and neither inherits the store of the workspace agent scope above them.

**Reading the two limits together.** They sit at opposite ends of the per-field model. A parent's skills, plugins and instructions always reach its child scopes, while a parent's memory never does.